**Q: My Swift base64 output for Zoom PKCE has plus signs, slashes and trailing equals signs in it. How does the Zoom plugin's example deal with those?**

It rewrites standard base64 into URL-safe form with three replacements: "+" becomes "-", "/" becomes "_", and the "=" padding is removed. The Swift example in the Zoom plugin's PKCE guide, in Anthropic's knowledge-work-plugins repository, applies this to both values, the `code_verifier` (encoded from random bytes) and the `code_challenge` (encoded from the verifier's SHA256 hash). For the challenge, where `hash` is that SHA256 result, the code is:

```swift
let challenge = Data(hash).base64EncodedString()
    .replacingOccurrences(of: "+", with: "-")
    .replacingOccurrences(of: "/", with: "_")
    .replacingOccurrences(of: "=", with: "")
```

The verifier gets the same chain on `Data(buffer).base64EncodedString()`, where `buffer` holds the random bytes.